A ferry company's timetable assistant, written in Java, has a cache class with a field typed `MessageParam.Content`. The developer moves from v2 to v3 of the Claude API's Java SDK, finds the nested type missing, and worries that the outgoing requests have changed shape too.

The change is in the types. In v2, `MessageParam` was a single class holding a `role` and a `content`. In v3, the version for API version `2026-10-21`, it is a union of `UserMessageParam`, `AssistantMessageParam`, and `SystemMessageParam`. The nested `MessageParam.Content` became the top-level class `MessageContentParam`, so the cache field takes that type.

`BetaMessageParam` is split in the same way, and its classes add a `Beta` prefix to the same names, as in `BetaUserMessageParam`. The SDK sends the same JSON as v2 did, with one exception: a beta system message now lists `role` ahead of `content`.